A fitness-coaching chat app on Claude Opus 5 writes today's date, the member's name and the workout mode into its opening instructions. Whenever the mode changes, the whole conversation is processed uncached.

Prompt caching on the Claude API is a prefix match, and top-level `system` renders ahead of all messages. A changing value there invalidates everything downstream. The system prompt should stay frozen, with dynamic context added later in `messages`:

```json
"system": [{"type": "text", "text": "<stable core>", "cache_control": {"type": "ephemeral"}}],
"messages": [
  ...history,
  {"role": "user", "content": "What should I do next?"},
  {"role": "system", "content": "Mode: recovery day."}
]
```

Claude Opus 5 accepts such mid-conversation system messages with no beta header. Where they are unsupported, as on Claude Sonnet 5, the context goes in as text in a user message. A message added at turn 5 invalidates nothing before turn 5.